Two engineers maintaining a lab-notebook assistant on Claude Fable 5 disagree about where refused questions should be rerouted. One wants the Claude API to take care of it remotely. The other would like it to happen in the client library that their app already uses. Both assume that only one of these is possible.

Either option is available. For Claude Fable 5, a refused request, one that was declined instead of answered, can be detected and fall back to another model on the server or in the SDK. Falling back means that a different model gets the request after the refusal.

The Claude cookbook guide "Classifier fallback and billing for Claude Fable 5" covers detecting the refusal and falling back in both places, so the engineers can compare the server route and the SDK route there before choosing.